Teams channel messages and meeting transcripts were examples of content that needed an extra read scope before Claude could read them through Claude Desktop's built-in Microsoft 365 connector. As released for third-party (3P) deployments on 2026-06-11 in v1.12603.1, the connector asked for read-only access unless configured further. Granting those additional read scopes was an administrator's job, done through the managed server entry's scope setting.